**Do chats, project files and cloud Cowork sessions all get the same search treatment under CMEK on Claude Enterprise?**

No, they split into two groups. Chats and project files are indexed for search under your customer-managed encryption key (CMEK) when they're added or updated after the key takes effect, which is up to a day after you add it. Content indexed earlier stays under Anthropic's key until it's updated or deleted.

Cowork sessions in the cloud, including cloud runs of scheduled tasks, aren't indexed. Search matches their titles and nothing else, so a descriptive title is what makes a cloud session findable later.